The migration judge in Anthropic's July 16, 2026 Claude Code migration guide, the check that evaluates original and ported code on equal terms, is built in three steps. First, Claude categorizes existing tests as expressible as external calls or dependent on internals that won't port. Second, the external-facing tests are rewritten as assertions that run against both codebases, with adversarial agents verifying the assertions aren't weakened. Third, the judge is validated: it must pass on the original code and fail on deliberately broken code.